Two background workers in a warehouse robotics system append findings to the same troubleshooting note. Now and then one worker's addition disappears, because the other read the older text and saved over it.

That note is a memory, a text document in a Claude Managed Agents (beta) memory store. UpdateMemory accepts an optional `precondition` carrying the SHA-256 hash of the content that the worker expects to replace:

```http
POST /v1/memory_stores/{memory_store_id}/memories/{memory_id}
anthropic-beta: agent-memory-2026-07-22

{
  "content": "<merged text>",
  "precondition": {"type": "content_sha256", "content_sha256": "<hash>"}
}
```

If the hash doesn't match, the API returns `409` with `memory_precondition_failed_error`. The worker then reads the memory again, merges its finding and retries with the new hash.

Update is the only memory operation that takes `precondition`. Create doesn't, and delete has its own optional `expected_content_sha256` parameter.